**HTTP-based MCP servers and standard output**

HTTP-based Model Context Protocol (MCP) servers may log to standard output (stdout). Such logging is fine because it doesn't interfere with the HTTP responses that the server sends. The well-known ban on writing to stdout belongs to STDIO-based MCP servers, where that output corrupts the JSON-RPC messages and breaks the server. For a TypeScript developer, this means the rule against `console.log()`, which writes to stdout by default, applies to STDIO servers and not to HTTP ones.